**The schedules tag of the Zoom Scheduler API**

The schedules tag covers five Zoom Scheduler API operations in the Scheduler reference of the Zoom plugin for Claude. The operation IDs mix singular and plural forms, so they are worth copying exactly. Each row pairs a method and path with its ID:

```
GET    /scheduler/schedules               list_schedules
POST   /scheduler/schedules               insert_schedule
GET    /scheduler/schedules/{scheduleId}  get_schedule
PATCH  /scheduler/schedules/{scheduleId}  patch_schedule
DELETE /scheduler/schedules/{scheduleId}  delete_schedules
```